Rogo researches companies and industries, according to its listing on the Claude Marketplace, where it appears as a finance research platform powered by Claude. The research covers four areas of analysis: markets, competitive landscapes, business models and key trends. The listing states that the purpose of this analysis is to support investment and advisory work.